The Claude Security API, which lets tools read and resolve vulnerability findings, shows projects and findings moved from the earlier version under new IDs, dated at the time of the move. As a result, a tool that imports findings may treat them as new. A project that is paused appears in the API with the status `paused`. Claude Security is available in beta on Enterprise plans.